One research request can be divided into subtopics, handed to several researcher subagents that search the web in parallel, and turned into a detailed report once their findings are combined. Anthropic demonstrates this multi-agent pattern for the Claude Agent SDK, together with detailed subagent activity tracking, in the Research Agent demo of the `anthropics/claude-agent-sdk-demos` repository. The application is meant to run locally during development, and production or large-scale use is not intended.